**Q: What happens if I ask ip-legal for a cease-and-desist letter but our own playbook says this kind of case should get a friendlier letter, or go straight to a filing?**

The `/ip-legal:cease-desist` skill in Anthropic's claude-for-legal repository checks for that mismatch. While calibrating to posture, it reads three practice-profile entries: `When we send a C&D`, `When we send a soft letter first` and `When we just file` (C&D means cease-and-desist). If the facts point to a soft letter or a direct filing, Claude is told to flag it before drafting, using this template: "Per your enforcement posture, this pattern matches [soft letter / filing]. Do you still want a C&D, or would you prefer [alternative]?" The choice stays with you.